**Q: Is `helm uninstall` alone enough to stop a compromised Claude Enterprise MCP tunnel stack?**

**A:** No. Once the Owner has archived the tunnel, and not before, run all four commands, which cut open calls:

```bash
kubectl delete deployment,replicaset -n mcp-tunnel -l app.kubernetes.io/instance=mcp-tunnel --cascade=orphan
kubectl delete pod -n mcp-tunnel --grace-period=1 \
  -l app.kubernetes.io/instance=mcp-tunnel,app.kubernetes.io/component=gateway
helm uninstall mcp-tunnel -n mcp-tunnel
kubectl -n mcp-tunnel get pods
```

The final command is your check: if a tunnel pod appears, repeat the commands. Two kinds may remain. The `mcp-tunnel-setup` pods of a failed setup Job can stay until you delete the stored credentials, and on Argo CD, finished pods of the `mcp-tunnel-cert-renew` CronJob can stay. Argo CD and `kubectl apply` installs omit `helm uninstall`, and Argo CD needs automated sync turned off first.